**I heard organization resources can only be applied by a human admin. True?** We'd love unattended Terraform runs to create workspaces, but I was told federation stops at the workspace level.

That's mistaken. On the Claude API, a Workload Identity Federation profile can manage organization resources with the Anthropic Terraform provider, within the permissions and constraints that apply to federation. Two conditions must both hold. The profile's federation rule has to grant the `org:admin` scope, and it has to target a service account whose `organization_role` is `admin`. A service account left at the default role, `developer`, isn't enough. Create that `org:admin` rule in the Claude Console. Once an issuer backs such a rule, later changes to that issuer are made in the Console too.